**I'm browsing Anthropic's `oncall-kit` repo and found `test-fixtures/corpus/threads/INC-2006.md`. Is that a real outage writeup, and what does the investigation look like?**

It is not real. The `anthropics/oncall-kit` repository labels INC-2006 "FICTIONAL — test fixture". The sample thread, dated 2026-06-02, starts when the `ci-failure-rate` alert fires, and a fictional responder, Mel Ortiz, works through these steps in order:

1. Scope the failure rate by pipeline for 6h versus yesterday with `sum(ci.test.failures) by (pipeline)`.
2. Check the timeline: the releases feed and merges to `ci/` paths in the last 2h.
3. Read one full failure log, not just the summary.
4. Name the root cause.
5. Route the fix to an owner.
6. Resolve once metrics are back to baseline, marked +30m in the thread.